**Removing an external key config**

Removing an external key config through the Claude API takes a **DELETE** request to `/v1/organizations/external_keys/{external_key_id}`, with the config's ID substituted for `{external_key_id}`. That path also serves retrieval with GET and partial updates with POST, so the HTTP method decides what happens to the config. The removal operation is called Delete External Key.